Two containers make up the tunnel stack and a third plays the private MCP server when a developer follows the quickstart for MCP tunnels on Claude Platform (research preview). The stack's images are referenced by sha256 digest, while the sample server's image is referenced by the tag `python:3.13-slim`. All three share one restart policy, shown here on the proxy with its volume mounts omitted:

```yaml
  mcp-proxy:
    image: us-docker.pkg.dev/anthropic-public-registry/images/mcp-proxy@sha256:d243d30642d39857a0579e465cb3b9bf3ae7c1141e83143bb6856777a31467a5
    restart: unless-stopped
```

The services are named `mcp-proxy`, `cloudflared` and `hello-mcp`, and they are defined together in `docker-compose.yaml`.